**Worked example: reading the Hanover Park tool list with a quarterly letter in mind**

Suppose that a fund manager wants to draft a quarterly letter using the Hanover Park plugin for Claude. Quarterly letters are among the outputs that the plugin's Claude marketplace listing says can be generated in minutes, alongside investor reports and slide decks. The listing also says that users can run analyses and surface insights for their partners that would previously take days to produce by hand.

The plugin lets users view and work with investment data across funds, specific companies and LPs (limited partners, the investors in a fund). A manager outlining the letter could match each part of it to the tools whose names fit the topic.

1. For a passage on the fund as a whole, the matching names are `get_fund_performance`, `get_capital_activity` and `get_management_fees`.
2. Company updates point toward `list_portfolio_companies` and `get_portfolio_company`, along with the two tools named for key performance indicators, `get_kpi_values` and `get_kpi_collection_status`.
3. Anything about the LPs themselves lines up with `list_investors` and `get_investor`.
4. Accounting figures correspond by name to `get_profit_and_loss` and `get_chart_of_accounts`.

Those four steps account for 11 tools. The remaining one is `get_user_context`, which brings the Hanover Park plugin's total to 12. This matching rests on the tool names alone and illustrates one possible outline for the letter.